"Who is in charge of this, and what do we need before we begin?" Marisol, a project manager at an architecture firm, keeps hearing those questions at kickoff meetings for the firm's Claude Enterprise deployment, and her notes have no answers yet.

The place for her to start is "The plan", the opening part of the Claude Academy course "Deploying Claude Enterprise with confidence: The five decisions that shape your rollout". It holds three lessons:

- "Five decisions and the frame"
- "Owners and intake"
- "Prerequisites"

By their titles, "Owners and intake" matches her question about who is responsible, and "Prerequisites" matches her question about what has to be in place. "Five decisions and the frame" comes ahead of both as the first lesson of the whole course. After these three lessons, the course moves on to its second part, Structure & Identity.